**Tools, sub-agents and hooks: which products have them**

Giving an agent a capability it can call, handing part of a job to a separate worker, and running a callback automatically when an event occurs are three distinct needs. The building blocks that meet them are called tools, sub-agents and hooks, in that order. These blocks are not unique to one Anthropic product. They underlie both Claude Code and the Claude Agent SDK, so the two products share this set of primitives.